**Q: I don't know my tax bracket. Someone told me tax-season-organizer falls back to 22% in that case. True?**

True. The skill in Anthropic's Small Business plugin has Claude apply the US federal bracket rate that fits the business type and estimated annual income, using 22% as the default unless you supply your bracket, and noting that assumption explicitly. The remaining steps are:

```
Total annual liability = federal income tax + SE tax
Quarterly payment = (total annual liability − payments made) ÷ quarters still ahead
```

SE tax is self-employment tax. As an illustration, a liability of USD 30,000 with USD 10,000 already paid and two quarters ahead gives USD 10,000 per quarter.